**Briefing: The 2026 State of AI Agents Report**

*What it is.* The 2026 State of AI Agents Report is a guide published by Anthropic on claude.com about how organizations use AI agents, meaning AI systems that act on a problem themselves without waiting for a person to direct each move. It is listed as a 57-minute read.

*Who was asked.* Anthropic partnered with the research firm Material on a survey of over 500 technical leaders in the United States. The respondents came from companies of different sizes and from different industries. The survey had two aims: to understand how organizations were using agents at the time, and to learn where they saw opportunity in 2026.

*The starting claim.* The report opened by stating that, over the several months before it was written, AI agents had "moved from experimental technology to infrastructure that enterprises use in production."

*The overall finding.* Anthropic summarized the survey results as "a clear picture of technology in transition" and named three movements:

1. From task automation to strategic impact.
2. From single-function pilots to cross-functional deployment.
3. From incremental efficiency to fundamental shifts in how work gets done.

*Scope.* All of those surveyed were technical leaders and all were in the United States, so the three movements reflect that population. The description of them as a transition is the report's own reading of the responses that Anthropic and Material collected.